# Code review: three misuses of `BUILTIN_TOOL_NAMES` in the TypeScript Agent SDK

`BUILTIN_TOOL_NAMES` is an alpha constant in the TypeScript Agent SDK (v0.3.301 or later). It is a readonly, alphabetically ordered tuple of Claude Code's built-in tool names, such as `Agent`, `Bash`, and `Read`, and it excludes MCP tool names. The submitted change uses it three times:

```typescript
import { query, BUILTIN_TOOL_NAMES } from "@anthropic-ai/claude-agent-sdk";

const names = BUILTIN_TOOL_NAMES as readonly string[];

const isValid = (name: string) => names.includes(name);     // A
const sessionHas = (name: string) => names.includes(name);  // B

const run = query({
  prompt: "Summarize this text",
  options: { disallowedTools: [...BUILTIN_TOOL_NAMES] },     // C
});
```

**Line A rejects good names.** A name is also confirmed when `Object.hasOwn(LEGACY_TOOL_NAME_ALIASES, name)` returns `true`, where that companion constant maps earlier tool names to current ones. Failing both checks still doesn't prove a name wrong, because the tuple omits MCP tools and some built-in tools.

**Line B answers a different question.** Membership in the tuple says nothing about what a session has. `TodoWrite` appears in it although it is disabled by default. Read the `tools` array on the session's `SDKSystemMessage`. That array contains MCP tools and calls the Agent tool `Task`, so translate each entry through `LEGACY_TOOL_NAME_ALIASES` before comparing it with the tuple.

**Line C leaves tools usable.** The intent is to block everything, but Claude can still use any MCP or built-in tool the constant omits. The wildcard denies every tool:

```typescript
const run = query({
  prompt: "Summarize this text",
  options: { disallowedTools: ["*"] },
});
```

One suggestion for typing: because the tuple consists of string literals, `(typeof BUILTIN_TOOL_NAMES)[number]` provides a union type of the names.